A plumber snaps pictures of a restaurant's water heater and utility closet, then asks how much of the quote can rest on them alone.

The discovery extraction reference of the proposal-builder skill, part of Anthropic's Small Business plugin, says photos are excellent for some things and worthless for others, and that honesty about which is which keeps the owner out of trouble.

Photos can establish equipment make and model from a nameplate, visible condition and age, access constraints, obvious obstructions, approximate layout, and what is already installed.

Photos cannot establish dimensions without a reference object, what is behind or above anything, the condition of concealed components, code compliance, or capacity.

The plumber's pictures may therefore identify the heater and show a tight doorway. They leave open the state of the pipes inside the wall.